**Where do the Admin API methods live in the Claude SDKs? We use Python, Go and a bit of PHP.**

They hang off an organization accessor on the client. The Admin API manages organization members, workspaces, invites, and API keys, and each SDK spells the entry point in its own style:

| Language | Entry point |
| --- | --- |
| Python | `client.organization` |
| C#, Go | `client.Organization` |
| Java, Rust | `client.organization()` |
| PHP | `$client->organization` |

For your stack, that means lowercase `client.organization` in Python, capitalized `client.Organization` in Go, and `$client->organization` in PHP. A Python call looks like this:

```python
client = anthropic.Anthropic()

organization = client.organization.retrieve()
```

On the command line, the `ant` CLI groups the same endpoints under `ant organization`.